A freelance data analyst is logged into a bare server over SSH with no project code at hand. A client is asking how the bulk job she sent to Claude is coming along, and she wants a single terminal command that answers it. The Claude API's Retrieve a Message Batch endpoint, found in the beta reference, can be called with curl. She sets `MESSAGE_BATCH_ID` to the batch's ID and `ANTHROPIC_API_KEY` to her key, then runs:

```bash
curl https://api.anthropic.com/v1/messages/batches/$MESSAGE_BATCH_ID \
    -H 'anthropic-version: 2026-10-21' \
    -H "Authorization: Bearer $ANTHROPIC_API_KEY"
```

The key travels as a bearer token in the `Authorization` header, and `anthropic-version` is set to `2026-10-21`. The call is idempotent, so she can rerun it whenever the client asks again.